The IP allowlist (beta), which limits covered requests for a Claude Platform or Claude Enterprise organization to listed IP ranges, may not reflect an edit right away. Allow up to 15 minutes for a change to apply. Claude Enterprise organizations have three cases in which the wait can run past that figure: connections that are already open, the Office add-ins, and Remote Tools.